**Q: I turned effort down in Claude Code and now it seems to ask me questions instead of digging through the repo itself. Is the setting really behind that, or am I imagining it?**

That pattern matches how Lydia Hallie's July 7, 2026 article describes the Claude Code effort level, the setting for how much work Claude does on a request. At lower effort, Claude would rather ask you for more context than spend tokens figuring something out on its own. At a higher effort level it takes more actions before it comes back to you, such as reading files, running tests and double-checking its work.